**Q: Checking my understanding with a spreadsheet case: asking how a VLOOKUP works is a chat question, but rewriting all my formulas is a Claude Cowork job?**

A: Correct, and Austin Lau of Anthropic used that very pair in his June 3, 2026 article. "How do I VLOOKUP something?" belongs in chat. Going through your spreadsheets and changing every VLOOKUP to INDEX MATCH, another way of looking up values, belongs in Claude Cowork. He drew the same line for meetings. Asking what to cover in a business review meeting is chat, while having Claude read the last three months of meeting notes in a Google Drive folder and build a QBR (quarterly business review) deck from your template is Claude Cowork.